**Q: Can I leave the old API key in the environment as a safety net while we trial federation for the Claude API?**

Not if you want federation to run. The Anthropic SDK ranks `ANTHROPIC_API_KEY` and `ANTHROPIC_AUTH_TOKEN` second in its credential order, right after constructor arguments, and either one overrides Workload Identity Federation (WIF) entirely. The key would be the credential in use, not a fallback. Migrating from API keys means removing both:

```bash
unset ANTHROPIC_API_KEY
unset ANTHROPIC_AUTH_TOKEN
```

Resist the shortcut of assigning an empty value. A variable holding an empty string can still occupy its slot in the precedence chain, so unset any credential variable you aren't using instead of blanking it.